Revoking a certificate authority (CA) on a Claude Enterprise MCP tunnel makes requests fail immediately on any install still using it. When moving to a CA that setup added, leave the old CA in place until the tunnel passes a tool call test. After that, identify it as the CA absent from your list of CAs in use, following the steps to revoke an unused certificate. Release 3.0.0 or later is required for research preview tunnels.